Claude's Research capability cites what it uses. As Anthropic described it on May 1, 2025, when Claude incorporates information from sources into its findings, it provides clear citations that link directly to the original material. Anthropic's stated reason is transparency: users can rely on the findings with confidence because they know exactly where each insight originated.